Conversation history for the Claude API doesn't need intact reasoning in every assistant message. If `max_tokens` truncated a thinking block, following it with a `user` message makes the request acceptable. Writing your own words into an empty thinking block achieves nothing, as the API disregards them. History that came from a non-thinking model or setting, and so has assistant messages without any thinking block, is valid under adaptive thinking.